**Q: I set `borderStyle: 'rounded'` on a `Box` in my Claude Code mod and got no border at all. Isn't that the name for curved corners?**

The name is `'round'`, not `'rounded'`. A `Box` element whose `borderStyle` prop names anything outside the recognized list draws with no border, which is what you're seeing. Change the prop to:

```js
borderStyle: 'round'
```

The ten names that `borderStyle` recognizes are `'single'`, `'double'`, `'round'`, `'bold'`, `'singleDouble'`, `'doubleSingle'`, `'classic'`, `'arrow'`, `'dashed'` and `'quote'`. In the terminal, `'round'` draws thin lines with rounded corners, giving a top edge like `╭──╮`. When a border goes missing from a tree that your `ui.render` hook returns, compare the value against those ten names first.